Anthropic's Claude product overview presents three finance uses, each shown with sample data. In the first, Claude pulls an earnings transcript and filing and returns a PowerPoint slide backed by a comps table (a comparison against peer companies) in Excel. In the second, Claude for Excel reconciles regional exports, each in its own format, into one summary with variances flagged for review. In the third, Claude for Excel rolls an H2 (second-half) budget forward with a new headcount plan and flags every changed cell with notes.